An application calling the Claude Messages API can stay within its request count and still be rate limited, because two token measures apply as well. A 429 error follows from exceeding any single limit, and the error says which one it was. When a `retry-after` header is present, its value is the number of seconds to pause before sending the request again. The limits, defined for each model class, are requests per minute (RPM), input tokens per minute (ITPM), and output tokens per minute (OTPM).